An editor's install wizard for remote MCP servers sits half finished because Tomasz, its developer, assumes he cannot set a server up without seeing its tools first. He is waiting for a static format that lists them.

He can go ahead with MCP Server Cards, the public metadata documents that describe a remote Model Context Protocol server before connection. SEP-2127 (created 2026-01-21, now Final) chose to ship cards without waiting for primitives, meaning tools, resources and prompts. Its reasoning was that discovery alone gives an end user or IDE what it needs to install and configure a server, and gives a registry what it needs to index one. None of that depends on knowing the tool list in advance.

Tomasz's wizard reads the endpoint, transports and protocol versions from the card, then calls `tools/list` once connected.